# Briefing: finding rate-limit help in the Zoom plugin's REST API skill

**Subject.** The `build-zoom-rest-api-app` skill is the reference skill for the Zoom REST API in the partner-built Zoom plugin, part of Anthropic's knowledge-work-plugins repository.

**What the skill says about rate limits.** It describes the Zoom REST API's rate limits as plan-based. The file `concepts/rate-limiting-strategy.md` lists limits by plan and also covers retry patterns and request queuing.

**When a newcomer meets the topic.** Rate limits are the fifth of seven steps in the skill's Quick Start Path. Four steps precede them: running preflight checks from `RUNBOOK.md`, understanding the API design, setting up authentication, and creating a first meeting. Two steps follow, namely setting up webhooks and troubleshooting issues.

**Where related material sits.** Documentation under `rest-api/` is split into four folders, and rate limits turn up in three of them.

| Folder | What it holds | Rate-limit material |
|---|---|---|
| `concepts/` | API architecture, authentication flows, rate-limiting strategy | `rate-limiting-strategy.md` |
| `examples/` | Complete working code for meetings, user management, recording downloads via webhooks, a webhook server and GraphQL queries | No dedicated file |
| `troubleshooting/` | Common errors and common issues | `common-issues.md` |
| `references/` | 39 domain-specific reference files | `rate-limits.md` |

**Suggested reading order.** For someone who is already hitting rate limits, the skill lists the strategy file first, then `references/rate-limits.md` for detailed tables, and then `troubleshooting/common-issues.md` for practical solutions.